Mei, a lab technician, has an agent enter sample labels into instrument software on a Linux desktop. A shell window is usually open beside it, and she is tempted to auto-approve all typing because the labels are only short strings.

With the Anthropic Python SDK's beta computer toolset (`computer_toolset_20260801`), the effect of typed text depends on what has focus. When a terminal, a run dialog or a launcher is focused, whatever is typed runs as a command. Screen content can also try to make the model (here `claude-sonnet-5-6`) type into the wrong window.

Mei should therefore gate typing with `confirm`, the callback asked before each call, and have it ask a person about `type`, `key` and `hold_key`. It should also ask about any click, scroll or drag that carries `text`, since that value can press any key. Only a return value of `True` lets the call run.